**Starting from a feature name or from a requirements document**

Mei, an in-house lawyer, has two launches on her desk. For one she knows only what the feature is called. For the other, the product manager has sent her a link to a full requirements document. How does she start a privacy write-up for each?

The `pia-generation` skill in the privacy-legal plugin of Anthropic's anthropics/claude-for-legal repository accepts both. It drafts a Privacy Impact Assessment (PIA), and its argument is a feature name or description:

```
/privacy-legal:pia-generation "Location sharing feature"
```

She can instead supply a link to the PRD, the product requirements document:

```
/privacy-legal:pia-generation
PRD: [Drive link]
```

The skill has an intake step that asks the product-team questions, and when a PRD has been provided, that intake can pull from it.